Eve Legal's custom harness is the infrastructure that the company built itself around the Claude models on its platform for plaintiff law firms. Anthropic's case study says that the harness reaches Claude through three routes: the native Claude Platform, Amazon Bedrock, and Google Cloud. It switches between these routes automatically so that workflows keep running as the company grows.